**Background work after the last turn**

Ingrid sends an agent one prompt to audit a website's broken links. The main answer arrives while helper agents are still crawling in the background, and she wonders whether the final cost covers their remaining work.

In the Claude Agent SDK's single message input mode, Claude Code waits for background subagents that are still running at the end of the final turn. What the last `result` message includes depends on how that wait ends:

* If the subagents finish, `total_cost_usd`, `duration_api_ms`, and `modelUsage` (`model_usage` in Python) include their work.
* If Claude Code stops them first, for example at the wait cap, those same fields can omit what the subagents spent after the final turn.

Ingrid reads the last nonzero `total_cost_usd`. When her subagents were stopped early, she treats that client-side estimate as possibly too low.